Someone at a film post-production house tries to create one more connection for the subtitle-review tools, and claude.ai answers "Limit of 10 tunnels reached." The developer's spreadsheet lists just seven in active use.

The message means the Claude Enterprise organization has hit its maximum of 10 MCP tunnels. What counts is every tunnel that isn't archived, whether or not anyone uses it. Each research preview tunnel in claude.ai counts too while it remains unarchived, and three such leftovers from early experiments explain the gap in the spreadsheet.

Archived tunnels don't count toward the 10, so archiving the ones the studio no longer needs makes room for a new tunnel. Alternatively, the subtitle-review MCP server could be added as a route on an existing tunnel, which can carry up to 100 routes.